The terminal is open and the developer of a beekeeping-advice bot is hunting through forums for the right commands to build Anthropic's Google Cloud bucket. Nothing has to be composed by hand. For customer-owned storage in Enterprise Frontier Safeguards (EFS, in beta), the **Connect storage** dialog in the Claude Console supplies both the file and the commands.

After entering the project number, bucket name and region, the developer selects **Terraform**. This step asks for the Google Cloud project's ID, a separate value from the number given earlier. The download is named `customer-bucket-setup-gcs.tf`, and it goes into an empty folder.

The setup commands are run from inside that folder. The dialog shows the two `terraform` commands with the developer's own values already filled in, so they can be copied straight into the terminal.